One team may run its campaigns in HubSpot and another in Marketo, so a plugin file needs a way to refer to whichever tool a user has connected without naming a product. Anthropic's marketing plugin, in the repository anthropics/knowledge-work-plugins, does this by writing a placeholder such as `~~marketing automation`, which can resolve to either of those products or to any other marketing platform that has an MCP server. The general form of this reference is `~~category`.